"Can the recordings land in our S3 bucket without passing through Zoom first?" a solutions architect asks while planning a video product. He has found the Recording Download Pipeline in the partner-built Zoom plugin (GitHub repository anthropics/knowledge-work-plugins) and assumes it does that.

It does not. The plugin warns that this pipeline is not Video SDK BYOS, where BYOS stands for Bring Your Own Storage. The pipeline waits for a Zoom Meeting cloud recording to finish and then downloads it from Zoom into your storage. Video SDK BYOS works differently: it saves recordings directly to S3, with no download through Zoom servers. Since the architect wants the direct path, the plugin sends him to its `zoom-video-sdk` skill for true BYOS. The download pipeline remains the fit for teams copying ordinary meeting cloud recordings after they complete.